**Which sessions need cleanup once an agent is unpaused, and who is allowed to do it? I've only just started operating self-hosted Claude Managed Agents.**

An administrator does it. The cleanup ends unfinished turns, and it covers every session of the agent that hasn't ended. It also covers the sessions of coordinators, the agents that use yours as a subagent, if those coordinators aren't paused.

Send each session a `user.interrupt` event by itself. That closes the open tool calls, but the agent can then answer an earlier message and call tools again. One interrupt may therefore leave the session working, so read its status and events a few seconds later and interrupt again if needed.